**Q: My understanding is that even Claude Ultra doesn't let me share a project with collaborators, and that I'd need Team for that. Have I got it right?**

Yes. Project sharing and collaboration is absent from all four individual Claude plans: Free, Pro, Max and Ultra. It is included on Team and on both Enterprise plans, self-serve and sales-assisted.

Three other features follow the same split on Claude's pricing page. Claude Motion, Claude Tag and Enterprise search are each included on Team and Enterprise and on none of the individual plans. Despite its name, Enterprise search comes with Team too. Individual plans do include Projects themselves, with up to 5 on Free, but without the sharing and collaboration feature.